Before a budget meeting, an IT asset analyst at a hotel group needs two lists: the meeting rooms that already have phone service, and the ones that still lack it. He is unsure whether his reporting script needs a different permission for each list.

It does not. The Zoom plugin, a partner-built Claude plugin in Anthropic's knowledge-work-plugins repository, includes a granular scopes reference that maps Zoom API endpoints to OAuth scopes, the permission strings an app requests. It gives identical scopes for "List Zoom Rooms under Zoom Phone license" and "List Zoom Rooms without Zoom Phone assignment":

```
phone:read:list_rooms:admin
phone:read:list_rooms:master
```

Either scope is listed for both endpoints, and neither endpoint has an unsuffixed form. The analyst can pick one of the two and use it to pull both the licensed rooms and the unassigned rooms.